**One switch for fine-grained tool streaming across the request?**

*I've heard Claude has fine-grained streaming for tool parameters. I assumed it would be a request-wide flag next to `"stream": true`. What's it called?*

The setting is `eager_input_streaming`, and you enable it on individual tools in the Messages API, so you pick which tools get it. It turns on fine-grained streaming of a tool's parameter values. By default, the API buffers each key and value of a tool call's `input` until it is complete, then emits them as several `content_block_delta` events of chunked partial JSON. That buffering can leave delays between events while the model generates a value. If three tools are defined and you want fine-grained streaming for only one, enable the setting on that one.